Reviewers are often handed a batch of changes with little or no background on them. To help, the Claude Code team sometimes asks Claude for an explanation that builds the changes up from first principles, and it throws the explanation away after the batch merges. In "How the Claude Code team uses Artifacts," Kevin Martin calls this kind of short-lived artifact a review brief.